A session transcript from Anthropic's Compliance API, whether local (run on a user's machine) or remote (run in the cloud), contains user prompts as `text` blocks, assistant responses as text output only, and tool calls with their results. Thinking blocks are never part of either kind. For a local session, the transcript reflects what Claude was asked to do and what it returned. It is not an account of what occurred on the device.